The Quality Standards of the `/research` slash command, in the research-agent demo of Anthropic's claude-agent-sdk-demos repository, are four requirements listed after the command's five-step research strategy. They call for a minimum of 3 sources per subtopic and for including diverse perspectives. They also call for flagging areas where information is uncertain or conflicting, and for noting knowledge gaps for potential follow-up.